During code review of a product-description writer on Claude Mythos 5.1, a colleague proposes freezing every field of the request after turn one, fearing that any variation will cost the model its earlier reasoning. That would stop the team from moving their `cache_control` markers or adjusting other settings per call.

The freeze is broader than needed. Preserved thinking's conversation check on the Claude API compares replayed `thinking` blocks against three things: the top-level `system` prompt, the set of `tools`, and the earlier `messages`. Differences in `cache_control` markers are not edits. Differences in request parameters outside `system`, `tools` and `messages` are not edits either.

`prefix_diff.py`, which diffs consecutive captured requests, ignores both for the same reason, so such pairs report `MATCH` when nothing else changed. Switching models is a different matter: a separate model check decides whether the current model can read a block at all.